**We're adding a "disconnect" button to our app, which uses Sign in with Claude and `offline_access`. I figured revoking any token we've saved for that user would cut everything off. Will it?**

Not any token: it has to be a recent one. When signing in with Claude (in beta), a sign-in that includes the `offline_access` scope makes a sign-in connection between the person and your app. To end that connection, along with all of its access and refresh tokens, send a revocation request whose `token` is the connection's newest refresh token, or the access token that came with it.

A token from before the person's latest sign-in with `offline_access` doesn't end the connection. Each refresh also replaces the refresh token, so have your disconnect button use the newest one you stored.